# What You Can and Cannot Take Back After Linking a Cloud Account to Anthropic

Change reviews usually ask how a step is rolled back. Here is the answer for linked cloud accounts, the AWS accounts, Google Cloud projects, and Azure subscriptions that an organization proves it administers so that Anthropic programs can apply in them.

**In your hands: verification access.** Linking includes granting Anthropic read access to your cloud, and what it covers depends on the cloud. You can remove this access later.

**In Anthropic's hands: the account link.** Only Anthropic can unlink an account or transfer it to a different organization. The link can have an effect from the start, because programs that you already have approval for can apply once the account is linked. Restrict linking to accounts that should carry those programs.

**Not reversible by you: the link that a refresh creates.** Suppose you link an account and later set up Claude Platform on AWS or Claude Models on Google Cloud (Anthropic managed) in it. Opening the account on the Verification Portal's **Linked accounts** page and clicking **Refresh** verifies it again and ties its new Claude Platform organization to yours. You cannot undo that tie yourself. The button exists only for AWS accounts and Google Cloud projects linked through the "Link a cloud account" steps.

**Before you link or refresh,** check for reasons to wait. Data retention is one to raise early: talk to your Anthropic account team before linking if you offer end customers zero data retention (ZDR), or if the account already has ZDR or a data retention exemption.